Counting how many Claude Message Batches have finished requires looking at all of them, across every page of the listing. In the Anthropic Python SDK, an ordinary `for` loop covers this, because iteration carries on from page to page automatically and does not stop after the first one. The method that feeds the loop is `client.messages.batches.list()`, shown here with `limit=20`.

```python
ended = 0
for batch in client.messages.batches.list(limit=20):
    print(batch.id, batch.processing_status)
    if batch.processing_status == "ended":
        ended += 1
```